**Load testing an MCP server with the MCP Inspector**

To put an MCP server under load with the MCP Inspector, use the CLI client, since neither the web client nor the TUI client offers load test flags. The options that shape and judge a run all share the prefix `--load-`, for example `--load-rate`, `--load-scenario`, `--load-concurrency`, `--load-max-p99` and `--load-duration`. They are used together with the `--load` flag after launching with `mcp-inspector --cli`.